Physicists at a national lab log in to the compute cluster with their Kerberos tickets and never type a password. The lab's systems administrator maintains a custom OpenSSH build for this and wants to know whether Claude Desktop will respect it or need separate credentials.

On macOS and Linux, Claude Desktop uses the device's OpenSSH client by default for SSH remote sessions. Authentication therefore relies on the Kerberos (GSSAPI), certificate, and `ssh_config` support of the lab's own OpenSSH build. Unless an installation is pinned with `sshClientPath`, the app runs the first `ssh` on the user's `PATH`, so the custom build should come first there or be pinned. Windows differs: the default SSH client there depends on the host. To use the device's OpenSSH client for every host, he can set `sshTransport` to `system-openssh` in Claude Desktop 1.52386.0 or later.